Zoom Video SDK sessions are not pre-created, which sets them apart from Zoom Meetings. As the authorization reference in the partner-built Zoom plugin for Claude explains, a session comes into existence automatically when the first participant joins with a given `tpc` value. `tpc` is the topic claim, or session name, inside the JSON Web Token used to join. No API call is needed to create the session beforehand.